**How can I tell whether my standalone Console org can turn on the Compliance API by itself? It's only a test org, if that matters.**

Open `platform.claude.com/data-controls/compliance` in Claude Console. Either of two results means the organization is not eligible for self-service enablement: the page returns a page-not-found error, or it loads without a **Compliance API** section.

For an eligible standalone Claude Console organization, an organization admin is the person who enables the Compliance API.

Being a test organization changes nothing about the steps. Test and production organizations go through the same enablement process.